Looking through an older Claude Code plugin for a model to copy, a QA engineer named Farah finds a folder of loose Markdown files, one per action. She is starting a new plugin for test planning and is about to imitate that structure.

That folder is `commands/`, which holds flat Markdown files, the older form of skills in a Claude Code plugin. New plugins should use `skills/` instead. Under `skills/`, each skill gets its own directory containing a `SKILL.md` file, so Farah creates the directory under her plugin's root:

```bash
mkdir -p qa-kit/skills/test-plan
```

She then writes `qa-kit/skills/test-plan/SKILL.md` with the skill's frontmatter and instructions. Plugin skills get the plugin name as a prefix, so with a plugin named `qa-kit` and a skill named `test-plan`, she runs it as `/qa-kit:test-plan`.